Some properties of a designed binder need laboratory work even when every computational check looks good. Expression, solubility and SEC fall in this group, as do affinity and kinetics, a specificity panel and Tm. So do protease and serum stability, the structure of the complex, in-vitro immunogenicity and any PK (pharmacokinetics). The binder-gauntlet skill in Anthropic's anthropics/life-sciences GitHub repository records this list as item B10, the things that must go to the lab regardless.